`session.status_idle` is a Claude Managed Agents session event, and receiving it does not guarantee that output files are already listed. An indexing lag of about 1-3 seconds separates the event from the files appearing in `files.list` (`client.beta.files.list` in Python). When the list comes back empty, retry once or twice.

```python
import time

for attempt in range(3):
    files = client.beta.files.list(
        scope_id=session.id,
        betas=["managed-agents-2026-04-01"],
    )
    if files.data:
        break
    time.sleep(2)
```